A director of underwriting is preparing a short training session for three new hires. Her team keeps its deals in Radix, and she wants to tell the group which jobs they can hand to Claude once the Radix Underwriting plugin is added.

The Radix Underwriting plugin for Claude includes four skills, each tied to one task:

- `create-deal-from-docs` creates and fills in a Radix deal from the property material that the user provides.
- `expense-benchmark` benchmarks a deal's operating expenses against its 10 closest comparable deals in the same account.
- `occupancy-forecast` builds a forward 30/60/90-day occupancy view from the latest rent roll.
- `rent-roll-compare` compares two rent rolls for the same deal and reports what changed.

She plans one exercise per skill. All four are skills for the Radix Underwriting MCP server, and the plugin bundles the connection to that server.